# The Order of the Routing Questions in `/cold-start-interview`

The setup skill of the litigation-legal plugin, published in the GitHub repository anthropics/claude-for-legal, asks three routing questions in sequence. Their answers shape the practice profile, the `CLAUDE.md` file that the plugin's other skills read.

**First: role.** Asked early, "How do you work litigation?" has four answers: in-house managing a portfolio, at a firm producing work product as an associate or paralegal, solo or small firm running a caseload, or something else. It determines which parts of the interview run, and it sets defaults and vocabulary for /matter-intake, /portfolio-status, /oc-status and every other skill.

**Second: side.** Directly afterward comes "Which side do you mostly represent?", answered with plaintiff/claimant, defense/respondent, both, or varies by matter. How risk is calibrated, the posture of demand letters, the stance in discovery and the construction of chronologies all depend on it, and /demand-draft, /demand-received, /subpoena-triage, /chronology and /claim-chart draw on it. The result is stored under `## Side` in this form:

```
plaintiff | defense | both [default plaintiff/defense] | varies
```

Answering "both" prompts a request for a default side. Answering "varies" means the side is asked for every matter.

**Third: practice setting.** Nine choices follow: solo practitioner, small firm (2–10), midsize firm, large firm / Am Law, in-house, government, legal aid, clinic and other. The choice adjusts the profile's escalation and supervision language, and "other" leads to a one-sentence description and the closest branch.

**An exception at this stage.** Some practices, such as maritime, tribal court, military justice or international arbitration, match none of the options. For them the skill instructs Claude to work from the user's free-form account and to mark template fields as filled, adapted or left empty, on the reasoning that a sparse but true profile is better than a forced fit.